Enterprise-managed auth, the Claude feature that lets admins provision Model Context Protocol (MCP) connectors through an identity provider, had named customers when it launched on June 18, 2026. Anthropic listed HubSpot, Ramp, and Webflow among the organizations that were rolling it out across their teams.